**Q: We have a legacy app on Ruby 3.0. Did the first alpha of Anthropic's Ruby SDK support it? What else broke in that release?**

It did not. Version 0.1.0-alpha.1 of the Anthropic Ruby SDK, released on 2025-04-08, raised the minimum supported Ruby version to 3.1 as a breaking change. Ruby 3.1 was chosen as the oldest version that had not reached end of life. Other breaking changes in that release included a flatter error hierarchy, tagged enums in Sorbet type definitions, and encoding objects in multipart encoding as JSON. It also supported this style of iteration on `Stream`s:

```ruby
for item in stream
  # handle each item
end
```

An app on Ruby 3.0 falls below the minimum that 0.1.0-alpha.1 set.